**Q: I tried to enable Auto-memory with `/memory` from a background session in Claude Code and couldn't. Oddly, disabling it seems allowed. Is that right?**

Yes, the restriction works in one direction only. Claude Code 2.1.285 (September 29, 2026) changed `/memory` so that Auto-memory can no longer be turned on from a background session. The same limit applies to a session that one of Claude Code's own tools started. Turning Auto-memory off still works in both kinds of session.

To switch Auto-memory on, run `/memory` from a session that is neither running in the background nor started by one of Claude Code's tools.